An advertising task stated in everyday language sometimes has to be converted into calls to the Spotify Ads API. The Spotify Ads API plugin in the Claude marketplace includes an agent intended for that situation, where a user describes the task in natural language and needs the matching API calls. The agent is named spotify-ads-request-builder.